**Q: I'm curious how Claude goes about digging into a competitor when I use the Marketing plugin's competitive-brief skill. What does it look up, and how far back?**

The skill, from Anthropic's knowledge-work-plugins repository, tells Claude to use web search across five areas for each competitor. First is the company website: homepage messaging plus the product, about and pricing pages. Second is recent news from the last 6 months, meaning press releases, funding announcements, product launches and partnerships. Third is content strategy, such as blog topics, resource types, social media presence, webinars and podcasts. Fourth is review sites and third-party comparisons, including analyst mentions and customer review themes. Job postings are the fifth area, and the skill marks them as optional.